**Remote debugging of a Zoom App**

Remote debugging is the alternative route to DevTools given in the Zoom plugin's Zoom Apps SDK Debugging Guide. It takes three steps: start Zoom with a remote debugging flag, open `chrome://inspect` in Chrome, and find the app's WebView there. The guide's caution applies here as well: DevTools availability depends on the Zoom client version and settings, and not all surfaces support it.